A call-center manager uses a ticket-tagging app every day but never saw a warning that its spending was getting high. Her colleague in finance did. She asks the app's vendor why.

Those messages come from Anthropic as part of Linked billing, the beta Claude API feature in which the customer's Claude organization pays for an app's usage. They go to the members of the customer organization who hold the Admin or Billing role. Anthropic emails them when the connection is made, when spend reaches 80 percent of the app's monthly spend cap, and when the customer unlinks the app. With a $500 cap, the warning goes out at $400. The vendor can explain that the recipients are set by role in the Claude organization, which is why finance got the email.